A 400 `invalid_request_error` is the Claude API's response when a request uses an API key scoped to the organization and omits the `anthropic-workspace-id` header. The message reads:

```text
This API key is not scoped to a workspace, so this request must include the anthropic-workspace-id header with the ID of the workspace to use. Add the header, or use an API key that is scoped to a workspace.
```

Either remedy works: supply the header with a workspace ID, or switch to a workspace-scoped key.